**Q: We're trying to split patients into finer subgroups than our generalist models manage. Would the Owkin connector for Claude help with that?**

Refining patient stratification is one of its use cases. Owkin's Pathology Explorer, which Claude accesses through the Owkin connector, profiles 6 distinct cell types at a granular level, among them understudied populations such as neutrophils and eosinophils. That can reveal subgroups that generalist models miss. Its spatial organization analysis also characterizes tumor micro-environment (TME) structures and phenotypes, going beyond simple counts. A prompt to try:

```
I'm looking for Lung Adenocarcinoma patients that might be resistant to immunotherapy. Are there cases with low immune infiltration in the TCGA cohort?
```

The integration is for Research Use Only.